Family-history searches take time. A genealogy agent on Claude Opus 5.6 can comb archive after archive without a word, so its harness, the program driving the tool loop, adds "the user hasn't heard from you in a while" after each batch of tool results. Dozens of stale copies collect, and the developer has begun deleting old ones from the history.

The Messages API has a form of mid-conversation system message made for this: the turn-scoped system message. It renders for one turn and then costs nothing. The harness sends a fresh nudge after every batch, the model receives only the newest copy, and nothing needs to be removed from `messages`. Dropping the cleanup also helps prompt caching, where a hit depends on the earlier prefix matching byte for byte. Other repeated nudges, such as "request independent reads together", suit the same treatment.